**A snapshot test of our Bedrock stream fails after upgrading: the `amazon-bedrock-invocationMetrics` frame is missing. SDK bug?**

It's an intended change in the `anthropic` Python SDK 1.x. When streaming from Bedrock, event types that the SDK does not know are now skipped, whereas earlier versions yielded them to your loop. The `amazon-bedrock-invocationMetrics` frame is the only known case of such an event, so it should be the single difference you see from this change.

If the frame was in the snapshot merely because it passed through, update the snapshot. If production code reads those invocation metrics, the failing test is telling you something real: that data is lost on 1.x, and the SDK asks users in that position to open an issue.